**Since the MCP tunnel is private to our Claude Enterprise organization, can I put an internal MCP server with no authentication behind it?**

No. An MCP server reached through a Claude Enterprise MCP tunnel has to meet three conditions: it must use the Streamable HTTP transport, it must require OAuth, and it must fit the limits for MCP servers.

Don't count on the tunnel stack's proxy to stand in for authentication. The proxy doesn't authenticate its caller, so any process that can reach it can reach your MCP servers. Before you add a route for that internal server, make it require OAuth, confirm that it speaks Streamable HTTP, and compare it against the limits for MCP servers.